Before choosing a model for its room-rate analysis agent, a hotel software team wants a fair bake-off: same task, same token allowance for the whole job, many Claude models. The engineer needs to know which candidates can enter.

Task budgets, a beta feature, give a model an advisory token budget for its full agentic loop. These models support them:

- Fable: `claude-fable-5-2`, `claude-fable-5-1`, `claude-fable-5`
- Mythos: `claude-mythos-5-2`, `claude-mythos-5-1`, `claude-mythos-5`, `claude-mythos-preview`
- Opus: `claude-opus-5-6`, `claude-opus-5-5`, `claude-opus-5`, `claude-opus-4-8`, `claude-opus-4-7`
- Sonnet: `claude-sonnet-5-6`, `claude-sonnet-5-5`
- Haiku: `claude-haiku-5-5`

On the Claude API, each trial changes `model` and keeps the rest fixed: `task_budget` inside `output_config`, for example `{"type": "tokens", "total": 64000}`, plus the beta header `task-budgets-2026-03-13`. A model outside this list stays out of the budgeted comparison.